**Q: How did the public APIs of the two toml TypeScript ports differ?**

One kept the Python API intact and the other redesigned it. Row 14 of the run1-toml difference report, in Anthropic's code-migration-kit-with-claude-code, compares two translations of toml 0.10.2's `encoder.py`.

Translation A, which followed the migration rulebook, preserved all names and classes. That included the `_dict: DictFactory` parameter, `TomlPreserveInlineDictEncoder`, and both `TomlNumpyEncoder` and `TomlPathlibEncoder` as documented shims.

Translation B, the scratch baseline, made four kinds of change. It dropped the `_dict` parameter, dropped the numpy and pathlib encoders, renamed `TomlPreserveInlineDictEncoder` to `TomlPreserveInlineTableEncoder`, and made its constructors take options objects.